The QuickBooks report traps file in Anthropic's Small Business plugin restricts how skills use `qbo_accounting_get_sales_by_product_summary`. They must never present it as covering a period, and must never report period-over-period product growth from it. Figures are labelled with the `period` value read off the payload. When product revenue is needed for a window, as in a quarterly review, a reorder cycle or a price check, the skill gets it from data that honours dates, such as the invoice list or Shopify's sales dataset for the online slice, and says which one it used.